**Which folder proves that data is flowing?**

Clicking through folders in a browser, Tomás can't tell whether test requests from his spreadsheet-formula helper left anything in the company's Google Cloud bucket. One folder answers the question.

For customer-owned storage under Enterprise Frontier Safeguards (EFS, in beta) on Claude Platform, list `slab/` in the Cloud Storage bucket. Build the path from the `bucket_name` and `organization_id` that were passed to the apply command during setup:

```bash
gcloud storage ls gs://<bucket_name>/<organization_id>/safeguards-data/slab/
```

Tomás first sends test requests with no sensitive data to the workspace, then runs the listing. Objects there show that Sealed Safety Data arrives. They tell him nothing about Transcripts or Safety Cases. If the command still stops with "One or more URLs matched no objects.", he contacts his Anthropic account team.